**No repetition warning, yet the scan ended `errored`**

A plugin's content scan can finish as `errored` although the earlier marketplace validation raised no concern about repetitive files. Validation in the Claude Enterprise Plugins API only estimates whether files are too repetitive to scan, so silence on that point rules nothing out. When the estimate does flag a plugin, the flag shows up even for organizations that have no plugin scanning in place. The warning code that carries it is `marketplace_sync_plugin_not_scannable`.